On her first day with the SearchAtlas Toolkit, a plugin from the Claude marketplace, an intern named Leila can't remember what she is able to type or which parts of SearchAtlas each option touches. Her manager is in meetings until the afternoon.

The plugin includes a command for this question:

```
/help
```

`/help` is the toolkit's command reference. It lists all `/searchatlas:*` commands, where the asterisk stands for any command name, and it describes which SearchAtlas capabilities each one uses. That covers both halves of Leila's problem: the list shows her what exists, and the descriptions show her what each command relies on in SearchAtlas, so she can pick the one that suits her task.